Three kinds of grade come out of a tutoring app's eval: a pass or fail on the final answer, a numeric readability score, and a score from a grader that also explains itself. The team wants each one displayed in a way that suits it, without formatting numbers by hand.

Claude's hillclimb eval report handles this through the `kind` field of a `Metric`, the object in the hillclimb/v2 `state.json` that describes one graded quality. There are three values. `"binary"` is displayed as a percentage with its count, n/N. `"float"` is displayed as mean±sd. `"judge"` is a float score that comes with an `explanation` for each rep, meaning each repeated run of a case.

```json
"metrics": [
  { "id": "correct", "kind": "binary" },
  { "id": "readability", "kind": "float" },
  { "id": "pedagogy", "kind": "judge" }
]
```

Here `correct` appears as a pass rate, while `pedagogy` carries the grader's reasoning beside each score.